# Porting a homemade tab tool to `browser_toolset_20260801`

A team that built its own tab tools before adopting the Claude API's browser use tool has several conventions to change in its executor, the code that carries out Claude's calls in the browser.

**1. Delete the success messages.** Strings such as "tab opened OK" no longer belong in results for `new_tab`, `switch_tab`, `close_tab` or `list_tabs`. A success is exactly one `browser_state` block, which is the structured tab inventory, with no text or image. The API writes the sentence Claude receives. Keep the failure messages: errors are plain text with `is_error: true` and no block.

**2. Check the identifier scheme.** The application still assigns each `tab_id`. A counter or the automation library's page identifier is fine if it is stable, non-empty, at most 4,096 characters, and free of control characters and Unicode line or paragraph separators. Remove any logic that recycles an identifier while an earlier result still lists that tab as open.

**3. Drop the arguments to `new_tab`.** Its `input` is empty. Open the tab, activate it, and return every open tab plus exactly one `tab_opened` entry naming the active one:

```json
{
  "type": "browser_state",
  "tabs": [
    { "tab_id": "p-7", "title": "Orders", "url": "https://example.com/orders" },
    { "tab_id": "p-8", "title": "", "url": "about:blank", "active": true }
  ],
  "state_changes": [{ "type": "tab_opened", "tab_id": "p-8" }]
}
```

Claude receives `Created new tab with tab_id: p-8, URL: about:blank. It is now the current tab.` The `url` here is the opening address, even if a redirect follows. Later results report wherever the tab is by then.

**4. Validate incoming identifiers.** `Switched to tab {tab_id}` and `Closed tab {tab_id}` are built from the call's `input.tab_id`, so the limits in step 2 cover the value Claude sends too. Answer a violating value with an error result.